A cluster administrator reviewing a colleague's deployment request asks exactly which keys, certificates and settings will be stored.

The Kubernetes tier of the Claude Agent SDK hosting cookbook creates three secrets and one ConfigMap in the `claude-agent` namespace:

```bash
kubectl -n claude-agent create secret generic anthropic-api-key \
    --from-literal=ANTHROPIC_API_KEY="$ANTHROPIC_API_KEY"
kubectl -n claude-agent create secret generic gateway-tenants \
    --from-literal=GATEWAY_TENANTS="$(openssl rand -hex 16):tenant-a,$(openssl rand -hex 16):tenant-b"
kubectl -n claude-agent create secret generic egress-proxy-tls \
    --from-file=ca.crt=certs/ca.crt \
    --from-file=proxy.crt=certs/proxy.crt \
    --from-file=proxy.key=certs/proxy.key
kubectl -n claude-agent create configmap agent-config \
    --from-literal=AGENT_IMAGE=$REG/agent:latest \
    --from-literal=STANDBY_POOL_SIZE=2
```

`anthropic-api-key` holds the API key. `gateway-tenants` holds token:tenant pairs, each token generated by `openssl rand -hex 16`; the gateway uses them to identify callers. `egress-proxy-tls` holds `ca.crt`, `proxy.crt` and `proxy.key` for the egress proxy. The `agent-config` ConfigMap holds `AGENT_IMAGE`, the image used for agent pods (`$REG` is the registry path), and `STANDBY_POOL_SIZE`, the number of warm pods, set to 2 in this example.